Collectors chat with a vinyl-record app running `claude-opus-5-6`. In one test, the model writes out what looks like a record label's discography address, yet that page never loads, while links pasted by collectors open normally.

The web fetch tool on Claude Platform, which retrieves webpages and PDFs, is enforcing a rule that limits data exfiltration. A URL is fetchable only if it appeared earlier in the conversation in a user message, in a client-side tool result (output from a tool that the application runs), or in a previous web search or web fetch result. An address found only in Claude's own output does not qualify.

The developer can have the collector paste the link, return it from the app's catalog tool, or enable web search so that it can surface in results. The `url_sources` parameter tightens the rule by no longer counting client-side tool results. Some exfiltration risk remains regardless.